**Q: So I asked the meeting service for a feature controller in my Zoom Windows Meeting SDK app, and it came back as a null pointer. What's going on, and where should I look?**

A controller returned as `nullptr` means the feature is not available in your SDK app type or in the current meeting state, according to the Windows Meeting SDK guide in the partner-built Zoom plugin from Anthropic's knowledge-work-plugins repository. The guide suggests three things to look at. First, check that the app is in a meeting, which corresponds to the status `MEETING_STATUS_INMEETING`. Second, verify the SDK app's permissions in Zoom Marketplace. Third, keep in mind that some controllers are only available to hosts or co-hosts.